Enterprise Frontier Safeguards (EFS) provides what Anthropic calls "state-of-the-art detection of sophisticated misuse" while remaining compatible with zero data retention (ZDR). It was developed with more than 100 customers and with cloud partners, AWS among them. EFS addresses a need that Anthropic attributes to many customers in regulated industries like financial services and healthcare: preventing misuse of AI without giving up control over where their data is stored or who has access to it.